Browser use costs about 2,100 more input tokens per request in definition overhead than computer use does, when each is declared to Claude with default members. The computer use toolset, `computer_toolset_20260801`, adds roughly 4,500 input tokens, and the browser use toolset, `browser_toolset_20260801`, roughly 6,600. Don't add the tool use system prompt on top of either number, since it is already counted there along with the member tool definitions. Standard tool use pricing governs both.